**Hi! My report generator ran for ages on Claude Opus 5.5, hit `server_timeout`, and the resumption type says `unavailable`. Do I really have to tell the user it's over?**

Not necessarily. In the Resumable Messages beta (header `resumption-2026-10-08`), a missing token means you can't resume with a token, but the turn doesn't have to end there. The feature's troubleshooting covers two situations: continuing a turn that has no token, and fixing a request that fails. Yours is the first kind. A `model_context_window_exceeded` stop is routed to the same no-token guidance.

Meanwhile, know what the response gives you. `content` holds the complete blocks, and it's empty when no block completed. `incomplete_content` shows the unfinished block for information only, so don't send its items back in `messages`.